`claude-lock.json` is a setup artifact of the `ant` CLI's `ant apply`, and a running Claude Managed Agents app should not depend on it. Copy the agent ID and environment ID, plus the deployment ID for a scheduled agent, into the app's own config or env vars once. Each ID sits in an entry keyed by the path that the `ant apply` plan printed:

```
resources["./agents/<name>.md"].id
```

From then on, runtime code loads the IDs from config or env.